A bank-reconciliation helper at Hannah's software company always calls three endpoints in sequence and then hands back a paragraph summarizing what it found. Another helper wraps one of the same APIs. Hannah is moving this work into the main agent and must decide what tools to build.

Anthropic's single-agent-loop-kit gives three pieces of advice in its fold step, where a subagent's API calls become tools the main agent calls directly. First, group tools by what the user wants, not by API: three endpoints always called in a row become one tool. Second, return raw results, because the main agent should see the data rather than another model's summary of it. Third, reuse: if another subagent already wraps the same API, the main agent needs it once.

Hannah builds one reconciliation tool that returns the data itself, and she does not duplicate the shared wrapper.